At `max`, the top level of Claude Platform's effort parameter for token spending, Claude Fable 5.2 and Claude Mythos 5.2 pursue capability without regard to token cost. Compared with `xhigh`, the next level down, requests run slower and cost more, and the gain is often small. Two uses remain for `max` on these models: measuring the model's ceiling, and handling the rare task where neither time nor tokens matter.